**Which way of using Claude lets me choose between S3 and Cloud Storage for EFS?**

*We have accounts on both clouds and haven't committed yet.*

Only Claude Platform, the Claude API set up in the Claude Console, supports both. Enterprise Frontier Safeguards (EFS, in beta) requires a bucket that you own, and the permitted provider depends on where you use Claude:

| Bucket provider | Works with |
| --- | --- |
| Amazon S3 | Claude Platform, Claude Platform on AWS |
| Google Cloud Storage | Claude Platform, Claude Models on Google Cloud (Anthropic managed) |

On Claude Platform on AWS, the bucket must be in Amazon S3. On Claude Models on Google Cloud (Anthropic managed), it must be in Google Cloud Storage.